Foreclosure, retaliatory firing and debt collection lawsuits are three situations that one Claude marketplace listing singles out. The intended users are homeowners facing foreclosure who represent themselves, employees fired in retaliation, defendants sued over debt collection, and other people priced out of legal representation. The plugin that says it is built for them is Courtroom5.